**Once threshold compaction fires, it's a clean slate, right? I planned to refresh the system prompt and prune unused tools at that moment. Claude Opus 5.5.**

It's a clean slate for only one of the three things that get checked. With preserved thinking on Claude Opus 5.5, the `signature` on a `thinking` block records the top-level `system` prompt, the set of `tools` and the messages before the block. After a threshold compaction block (the summary from the Claude API's server-side compaction), the check restarts for `messages` alone. `system` and `tools` remain checked across the compaction.

So a re-rendered system prompt or a shortened tool list is still an edit, even right after the compaction. Keep sending both exactly as you did before it.